**How do we get Claude for Government usage and cost data into our own tooling?**

Have an admin turn on the Analytics API. The setting is under Settings > Config in Claude for Government. The Analytics API is the programmatic route for bringing usage and cost into an organization's own tools, and it supplies the same figures that Organization Owners can view as usage and estimated spend. It is in beta, as Anthropic's Claude changelog stated on Dec 17, 2026. The first step belongs to an admin, so a developer building the integration should ask one to enable it under Settings > Config.